**What Anthropic's Development Partner Program is**

Anthropic's default for commercial products, such as Claude Enterprise and the Claude API, is that the data customers generate is not used to train its models. The Development Partner Program is the voluntary route for an organization that wants to contribute some of its data anyway. An eligible organization that takes part shares its Claude Code sessions with Anthropic and allows them to be used to improve Anthropic's services, model training included.

Participation is optional, and it is not open to every account. Any account on Anthropic's zero data retention agreement is ineligible.

The program covers a narrow slice of an organization's activity. Anthropic receives the Claude Code input and output tokens that come from the first-party Claude API, and nothing else. When an organization uses the commercial products, two categories stay outside the sharing arrangement: use of the Claude apps, and API calls that are unrelated to Claude Code.

Shared sessions serve three purposes. They help Anthropic enhance Claude's coding capabilities across all users. They also let Anthropic improve its models based on actual developer workflows. Finally, they contribute to advancing the field of AI-assisted coding.

An organization that never joins stays under the default, so its commercial product data, Claude Code sessions included, is not used for model training.